The Artifacts page in Claude lists up to 300 of a user's most recent standalone Claude Design projects that haven't been moved. Selecting one opens it in the standalone version at claude.ai/design. Until they are moved, projects stay in that version and keep working there until it closes on December 14, 2026.